The owner of an online tea shop notices that AI-generated answers have started naming her store. Sales rose the same month, and her business partner wants to credit the mentions. She is not sure that being named brought anyone to the site.

Automations.app's AI Search & SERP plugin, on the Claude marketplace, includes `ai-search-referral-attribution` for this question. The skill evaluates AI-answer visibility separately from observable referrals, organic visits and conversions, so appearing in an answer is not merged with traffic or sales. The evaluation comes with clear attribution windows, the periods within which an outcome is credited to something earlier. It also includes caveats about the denominator, the total behind a rate, and about missing sources. For the shop owner, the mentions are one measurement and the visits and purchases she can observe are others.